After each styling change, Lucas switches to his browser, reloads the app on his local dev server, and checks by eye that nothing went blank. He also has a twelve-step bug report that he keeps putting off reproducing.

With the Playwright MCP server connected, Claude Code can take on both jobs. This local Model Context Protocol server gives Claude a browser, and he can try it with a simple request in a session:

```text
Use playwright to open https://example.com and tell me the page title
```

A browser window opens so he can watch the work happen. In Claude's output, the tool calls are labeled with the `playwright` server name and the action, such as `browser_navigate`. From there he points it at his dev server to confirm a page still renders after a change, or has it walk through the bug report step by step.